**Reference: when vault credential mistakes are reported**

Claude Managed Agents (beta, header `managed-agents-2026-04-01`) stores third-party secrets in vaults. A vault is the collection of credentials associated with one end user. Some credential mistakes are caught when you write the credential, and others appear only once a session uses it.

*Rejected at write time*

| Request | Result |
| --- | --- |
| A create or update that leaves both `header` and `body` disabled in an `environment_variable` credential's `injection_location` | 400 |
| `null` sent for `injection_location`, or for `header` or `body` inside it | 400, "omit the field instead" |
| A new MCP credential whose `mcp_server_url` matches an active credential in the same vault | 409 |
| A new environment variable credential whose `secret_name` matches an active credential in the same vault | 409 |

`injection_location` selects the request parts that receive the secret, and at least one part has to stay enabled. A successful response reports both booleans with their resolved values, even if you sent only one.

The two keys, `mcp_server_url` and `secret_name`, are fixed for the life of the credential. An update cannot rename them, so archive the credential and create a replacement under the new key. Capacity is limited as well: one vault holds at most 20 credentials.

*Reported at session runtime*

The secret itself is stored as you provided it, and nothing validates it before a session runs. A mistyped or revoked API key is therefore accepted on create. It shows up later as an authentication or downstream error during the session. That error is emitted, but the session is not blocked and continues.